# Questions about Zoom scopes that are easy to mix up

Several Zoom granular OAuth scopes cannot be guessed from the endpoint name. The answers here follow `granular-scopes.md`, the scope reference in the partner-built Zoom plugin for Claude (anthropics/knowledge-work-plugins).

**Does "Get meeting reports" use `report:read:meeting`?**
No. It uses `report:read:user:admin` or `report:read:user:master`. The `report:read:meeting` scope belongs to a different endpoint, "Get meeting detail reports".

**Which other report scopes mention users?**
There are two. "Get active or inactive host reports" takes `report:read:list_users`, and "Get sign In / sign out activity report" takes `report:read:user_activities`. Both end in `:admin` or `:master`.

**Are billing reports and invoice reports under one scope?**
They are listed separately. "Get billing reports" maps to `report:read:billing:admin` or `:master`, and "Get billing invoice reports" maps to `report:read:billing_invoice:admin` or `:master`.

**Do all SIP Connected Audio "Assign" endpoints use `write`?**
Two of the three do. "Assign SIP trunks" uses `sip_connected_audio:write:trunks:master` and "Assign numbers" uses `sip_connected_audio:write:numbers:master`. "Assign SIP trunk configuration" uses the `update` action on another resource, `sip_connected_audio:update:settings`. Its read counterpart, "Get SIP trunk configuration", is `sip_connected_audio:read:settings`, and both settings scopes come in `:admin` or `:master` form.

**If "List SIP trunks" has an `:admin` scope, does "List SIP trunk numbers" have one too?**
It does not. `sip_connected_audio:read:trunks` is offered with both suffixes, but listing trunk numbers is given only `sip_connected_audio:read:numbers:master`. That endpoint is one of five `:master`-only entries, along with the two `write` assignments above, "Delete a SIP trunk" (`sip_connected_audio:delete:trunks:master`) and "Delete all numbers" (`sip_connected_audio:delete:numbers:master`).